**MCP Python SDK: installation**

The MCP Python SDK is the official Python library for MCP, used to build MCP servers that give Claude tools. Claude Academy's course on building an MCP server has developers install it first, before writing any server code. The command is run inside a new virtual environment with Python 3.11 or later:

```bash
pip install "mcp[cli]"
```

After installation, the next step in that course is creating a `server.py` file for the server.